# Design note: what belongs under `/mnt/memory/`

This note is for teams writing tools and scripts that run inside self-hosted sandboxes for Claude Managed Agents, which is in beta on the Claude API. A memory store is attached to a session at creation, and your worker places a local copy of it in the sandbox.

**Layout.** Each store has a `mount_path` (spelled `mountPath` in Java and PHP and `MountPath` in C# and Go), and the worker downloads the store there once it has claimed the session's work item. For a store called "User Preferences", the result is `/mnt/memory/user-preferences/`. The location is identical on cloud sessions, and the agent learns about it from the session's system prompt.

**No temporary files beside the stores.** A path such as `/mnt/memory/tmp.txt` lies outside every store directory and is not scratch space. The worker's file tools reject writes to such paths. A shell command that writes there produces a file that is never synced to any store.

**Cleanup scripts must spare the marker.** Inside each store directory sits `.anthropic-memory-store`, the file linking that directory to its store. If a script removes or modifies it while other files remain, the worker doesn't sync the directory and leaves it on disk when it finishes with the session.

**Inspecting memories.** Self-hosting doesn't change how you review memory. Viewing and editing memories in the Claude Console, memory versions and redaction all work as they do for cloud sessions. To see when the agent read or wrote a memory, look in the session's event stream, where those operations are ordinary tool events.